The entity-compliance skill (corporate-legal plugin, `anthropics/claude-for-legal`) has Claude hand a non-lawyer a brief for an attorney when a filing has not been reviewed. It covers:

- Entity, jurisdiction, filing type and due date.
- The tracker's record of the last filing: date, fee, officer/director information last reported.
- Open questions: whether officer/director information is still accurate, and whether the registered agent or principal office has changed.
- What could go wrong: out-of-date officer information, a missed deadline triggering franchise tax or dissolution, a fee calculation error.
- What to ask: whether a filing is needed this year, whether charter amendments or officer changes need reflecting, and who should sign.